**Q: Does the "Claude for Investing Teams" webinar say anything about adoption at actual firms, or is it all features?**

Adoption is part of the agenda. Anthropic's on-demand session includes real demos and adoption best practices from real firms, and it names Apollo as an example. Anthropic describes these as proven best practices on how to roll Claude out to investment teams. Apollo is also represented among the featured speakers by Victoria Yeow, Private Equity Principal at the firm. She appears alongside two Anthropic speakers: Peter Nolan, Head of Asset & Wealth Management, and Jonathan Kim, Asset & Wealth Management GTM. The intended audience is investment professionals at private-markets firms.